Whether a proposed new Claude cookbook fits the repository is judged on three points: a direct focus on Claude API or SDK capabilities, practicality with clear educational value, and differentiation from content that already exists. Claude applies these criteria when a GitHub issue has been classified as a Cookbook Proposal. They are written into the response-drafting step of `.claude/commands/review-issue.md`, the review-issue command in anthropics/claude-cookbooks.